One connected account is what Anthropic suggests beginning with for a user who wants to ask Claude about their money. The first step depends on a new entry showing up in the Claude sidebar; when it is visible, the user opens it and links that account. The entry to look for is Personal Finance, the beta feature announced on November 5, 2026 as Personal Finance in Claude.